**Audience, tenant, issuer: who is who in a workload authorization grant?**

These terms appear on `wag` credentials, in beta in Claude Managed Agents. The issuer is a URL that identifies your organization. The audience is the authorization server that receives the grant, and the tenant is your account on that server. The optional field `aud_tenant` is short for "audience tenant" and holds that account's identifier, such as `acme-prod`.

The field exists because your issuer is identical for all of your accounts, while one authorization server often serves many accounts. With `aud_tenant` set, the authorization server can issue the token for the correct one. The Java and PHP SDKs spell it `audTenant`, and C# and Go use `AudTenant`.